Phrases such as "linux meeting bot", "headless zoom bot", "zoom raw recording linux", "meeting transcription bot", "zoom docker bot", "pulseaudio zoom" and "meeting sdk raw data" are declared as triggers for one skill in the partner-built Zoom plugin for Claude. That skill is `meeting-sdk/linux`, which covers headless bots on the Zoom Meeting SDK for Linux and is marked as not invocable by the user:

```yaml
user-invocable: false
```